**Getting uploaded project files onto a lab server for Claude Science**

Suppose data sits in a project's uploaded files, and the analysis should run on a Linux server. Chat from within that project, and Claude can copy the uploads over so Claude Science code on the server has them. This copying is available for Linux machines connected by the recommended, sandboxed method, which is remote control.